**`claude purge`**

`claude purge` is a Claude Code CLI command that deletes a project's transcripts along with related state. Transcripts are the JSONL files where Claude Code saves each session's conversation. Without the command they age out under the retention sweep rules, with a default retention of 30 days; running it removes them earlier than that sweep would.

```bash
claude purge
```